**What does `create: false` do in the values file for self-hosted Claude Managed Agents? It looks like it would switch the runtime class off.**

It doesn't disable anything you made. The setting belongs to the `runtimeClass` block that you add to `cma-values.yaml`, the sandbox values file, so that sandboxes use `runc`, the standard container runtime:

```yaml
runtimeClass:
  name: runc
  create: false
```

Here `name: runc` points the sandbox chart at the Kubernetes RuntimeClass you created yourself with `kubectl apply -f runc.yaml`. On Amazon EKS, `create: false` stops the chart from creating a class of its own. After saving the file, install or update the sandbox chart with Helm. This setup is meant for nodes that can run neither gVisor nor Kata, as agents' commands under `runc` share the node's kernel.